Requests sent through a Claude Enterprise MCP tunnel stop working on the day its certificate authority (CA) runs out, and no automatic CA renewal prevents that. A team that provided its own CA and key at deployment has the earlier cutoff: the move to a new CA needs to be done with over 90 days still left. For other deployments, the cutoff is the expiry date itself. The planning falls to you because the tunnel stack never renews the CA.